Things happen on a utility company's website that a meter-reading agent didn't ask for: a help tab pops up, a bill downloads, an alert appears. The developer records them in a private log that `claude-sonnet-5-5` never sees.

The SDK browser toolset (beta, Python and TypeScript) has a place for them. The driver's state report, returned from `_browser_state` (TypeScript: `browserState`), includes `state_changes`, covering what changed since the last report. It holds opened tabs, download events, one entry per navigation blocked by the driver's request hook, and one entry per native dialog the driver dismissed.

The last two entries take these forms:

```python
anthropic.tools.browser.BetaNavigationRefused()
anthropic.tools.browser.BetaDialogDismissed(kind=..., message=...)
```

```typescript
{ type: "navigation_refused" }
{ type: "dialog_dismissed", kind, message }
```

Those two aren't API state changes; the SDK passes them to Claude as text outside the `browser_state` block.